Two configuration files have to agree in a Docker Compose install of a Claude Enterprise MCP tunnel. Every name under `servers` in `config/tunnel-client.yaml` needs a matching route in `config/mcp-proxy.yaml`. If you listed a server for the tunnel client and gave the proxy no route, add the missing route and then apply the edit. That's the fix when the proxy's log shows `no route for host`.